**Remote Control failure reasons that mean the session changed elsewhere**

Three failure reasons in Claude Code Remote Control, the feature that connects claude.ai/code or the Claude app to a local session, report a change made somewhere else:

- "Another connection took over this session": another device or Claude Code session holds it now. Run `/remote-control` only to take it back.
- "This session was ended or archived from another device or app": run `/remote-control` only if you want the session back. Claude Code reopens an archived session.
- "The server no longer reports this session": it may have been deleted from another device or app.